Between a prompt containing a link and an answer based on that link's content, four things happen on the Claude API. The model, for example `claude-sonnet-5-6`, first judges from the prompt and the URLs at hand whether retrieval is called for. The API then obtains the page's full text. PDFs take a special path, arriving base64-encoded and receiving the same processing as a directly attached PDF. Last, the model analyzes what came back and replies, optionally citing it. This pipeline is the web fetch tool, active once added to the request.